**Reviewing a colleague's Python and I'm not sure what this does to the customer's record. Is that empty string a bug?**

```python
client = anthropic.Anthropic()

profile = client.user_profiles.update(
    profile_id,
    external_user_details={"account_status": "suspended"},
    metadata={"trial_cohort": ""},
)

print(profile)
```

The empty string is deliberate. This call to Anthropic's Python SDK updates the Claude Platform user profile whose `uprof_` ID is in `profile_id`, and it makes two changes. It sets `external_user_details.account_status` to `suspended`, which records your own decision about the end customer's account. It also deletes the `trial_cohort` key, because an empty string removes a `metadata` key during an update. Other metadata keys and any fields not sent keep their stored values.